An overnight code-migration agent makes hundreds of tool calls, and its history grows with each one. The team maintains a hand-written routine that condenses old turns. They hope to delete it when they move to Claude Mythos 5.2 on Amazon Bedrock.

The platform feature for condensing a long conversation is compaction, which is in beta on Amazon Bedrock in general. That status doesn't settle support for this model, which Bedrock serves only on the `bedrock-runtime` endpoint.

Anthropic's docs don't list Claude Mythos 5.2 or Claude Fable 5.2 on Bedrock for on-demand compaction, background compaction or keep-tail compaction. Neither model is listed there for the tool runner compaction helper either. The team shouldn't count on any of those four. Keeping their own routine is one way forward, and using the first-party Claude API, after checking model support there, is another.